Legacy Claude models, meaning those earlier than Claude 4.6, sit outside data residency pricing. They are billed at the standard rate, with no 1.1x multiplier for US-only inference. They also don't support `inference_geo`, the Claude API parameter that picks the inference location, so any request to them that includes it returns a 400 error, whichever value it carries. The automatic migration from the legacy global routing opt-out left their pricing unaffected.